An app that reports on who signed up for a Zoom event and who showed up needs a separate OAuth read scope per report. Sign-ups come from `zoom_events:read:event_registration` for events and `zoom_events:read:vod_registrations` for video on-demand (VOD) channels. Turnout comes from `zoom_events:read:event_attendance`, which covers the Live or Lobby event attendance report, and `zoom_events:read:session_attendance`, which covers the session attendance report. Each has an `:admin` variant. These four endpoints belong to the Zoom Events Reports group in the Granular OAuth Scopes reference of the Zoom plugin, a partner-built plugin in anthropics/knowledge-work-plugins.